**A conversation about a Git-synchronized plugin**

Priya maintains a plugin whose marketplace is synchronized from Git. She asked Tom why the Claude Platform Plugins API reported its content scan as `errored`.

**Tom:** What does `reason` say? If your request sends the `ce-plugins-2026-09-01` beta, expect hyphens instead of underscores.

**Priya:** `scan_invalid_archive`.

**Tom:** Then rescanning won't help, and the files have to change. Look for very repetitive content, or for two paths that differ only in letter case, Unicode normalization, or trailing dots and spaces.

**Priya:** The repository has both `Read.md` and `read.md`.

**Tom:** Rename one of them in the repository. The next synchronization stores the new version. The API can't start a synchronization, but someone who manages the marketplace can do it in claude.ai.

A day later, the new version read `scan_unavailable`.

**Priya:** Is my archive wrong again?

**Tom:** That reason is different. Wait a few minutes and read the version again, then list the plugin's versions, and act on any result that changed. When results are unavailable, every scanned version in the response shows `scan_unavailable`, even a `completed` one. If another scanned version shows something else, your version's scan couldn't run and needs a new scan. If they all match, upload nothing and check again.

**Priya:** For how long?

**Tom:** Pick your own limit, an hour for example. At the limit, get a new scan only if no version of the plugin has ever had `pass` or `warn`. If one has, come back to it later.